**Post-rollout checklist: `disableRemotePreviewScripts` in the Claude desktop app**

`disableRemotePreviewScripts` is a managed setting that stops scripts in HTML files opened from SSH and WSL sessions in the Claude desktop app. These are the symptoms an administrator may see after deploying it.

**Scripts still run, and the key is on the SSH host or inside the WSL distribution.** The desktop app doesn't read the key from either place. It has to come from managed settings.

**Scripts still run, and the key is absent or `false`.** The default is unset, which has no effect, and `false` doesn't turn scripts off.

**Nothing changes in the terminal.** This is expected, because the terminal Claude Code CLI ignores the key.

**The Browser pane blocks scripts but the file pane doesn't show the file as code.** The two panes have different minimum versions: Claude Desktop v5.1231.0 for the Browser pane and v7.37095.0 for the file pane.

**An install older than v5.1231.0 still runs preview scripts.** For the Browser pane's HTML previews on those versions, also set `disableBrowserExternalNavigation`. It turns off external browsing too, and its effect on Cowork and chat should be checked first.

**Windows users lost their WSL sessions.** Creating a managed settings file on Windows has this effect, and WSL sessions stay unavailable until the administrator allows them.

**The computer had no Claude Code managed settings before this change.** In that case the newly created managed settings also need `parentSettingsBehavior` set to `"merge"`:

```json
{
  "disableRemotePreviewScripts": true,
  "parentSettingsBehavior": "merge"
}
```